**Worked Example: Following an Ad Policy Through the Pipeline**

This walkthrough traces two phrases quoted in Anthropic's "Content policy enforcement with Claude" cookbook, part of the claude-cookbooks repository, through the pipeline that the cookbook builds: "no one who looks under 25" and "only in New Jersey."

**Step 1: Compile.** The developer defines a field schema, the set of typed fields that describe a submission. The compiler uses Claude to turn each policy clause into rules over that schema. A static validator then checks every rule against the schema, and any problems it finds go back to Claude to fix.

**Step 2: Sort the hard clauses.** "No one who looks under 25" calls for judgment, so it becomes a judged field, one that is answered later during extraction. Had the policy held a clause that can't be checked at all, the compiler would list it as uncompilable rather than quietly dropping it.

**Step 3: Extract.** An ad creative arrives. The extractor reads its text and its image into typed fields, including the judged one, with a single API call. That call is the whole per-review cost.

**Step 4: Decide.** The rule engine applies the rules to the fields. A rule scoped "only in New Jersey" is an example of scoping to placement. If the model couldn't determine something a rule needs, the submission goes to human review and no guess is made.

**Step 5: Re-check.** Should the same creative be considered for another placement, or should a new ruleset version be adopted, checking it again costs nothing, according to the cookbook.